**`BlobResourceContents`, Resources and small files in MCP**

Resources and `BlobResourceContents` already cover server-to-client delivery of small files in the Model Context Protocol (MCP). For that reason the MCP File Uploads Working Group lists small-file delivery from server to client as out of scope. The group's secondary download work concerns different cases, namely files too large for a JSON-RPC message and files that need authorization to fetch.